The Models API field `capabilities.code_execution.supported` tells you whether a Claude model supports programmatic tool calling, the feature where Claude calls your tools from code in a code execution container. Read it before sending a request. Accepting the tool version is not the same as supporting the feature: Claude Haiku 4.5 accepts `code_execution_20260120` and later code execution tool versions, yet it doesn't support programmatic tool calling.